A location's hot desk usage is available from the Zoom Rooms API through `GET /workspaces/usage`, operation ID `getHotDeskUsage`. Assigning a desk uses PUT on `/workspaces/{workspaceId}/assignment`, the operation named `setADeskAssignment`. That same assignment path answers GET to look up the desk assignment and DELETE to clear it. These four calls are part of the Workspaces tag in `rooms.md`, the inventory bundled with the partner-built Zoom plugin in anthropics/knowledge-work-plugins.